**`global.` profiles when `inferenceModels` is unset**

`global.` is a prefix of Amazon Bedrock inference profiles, and AWS can process a request to such a profile in any commercial AWS Region. In Claude Desktop on 3P (third-party inference) with Amazon Bedrock, these profiles can come into use when no `inferenceModels` list is set. The model picker can then offer every Claude inference profile that the account lists, `global.` ones included, and a new session can start on a `global.` profile. Going without a list is possible only with a bearer token or credential helper.